**How does a self-hosted server know that I'm calling its Files API?**

*Newcomer here. We just gave our self-hosted Claude Managed Agents server a file store. Is there a special upload format, or some opt-in that my client has to send?*

There's an opt-in, and it's a beta name: `self-hosted-files-2026-12-09`. Your client uploads files the same way that it would on the hosted service and adds that beta to the request.

The requirement covers more than uploads. A request that uploads, lists, reads, downloads, or uses a file without the beta gets a `400` error from your server. The Files API is in preview on self-hosted servers, and the beta belongs only on requests to your own server, because the hosted service refuses it.